One critical security vulnerability "was very hard to catch for engineers after hours of investigating," a customer said once an AI review tool had identified it. Problems of this kind, complex vulnerabilities and subtle behavioral issues, slip past syntax analysis and traditional static analysis tools, according to Anthropic's customer story that carries the quote. The story credits the detection of such issues to Qodo, whose code review products run on Claude.